`helpers.md` in anthropic-sdk-ruby usually gains a section when a new user-facing helper is added to the `anthropic` gem, and the helper usually comes with an example as well. Both use a current public model id, like the neighbouring examples. User documentation beyond `helpers.md` lives outside the repository (CONTRIBUTING.md is the pointer for that), so the repository's CLAUDE.md asks authors to say in the pull request what needs documenting.